**Helm and Docker Compose side by side: capturing logs from a compromised Claude Enterprise MCP tunnel**

Saving the logs is the first task of the engineer who runs the tunnel stack. The destination is `~/tunnel-logs.txt` on both platforms, the time limit is 1 minute, and every further install or project gets a different file name.

**Helm** runs `kubectl logs` twice, with `--previous=false` and then `--previous=true`, and appends both passes with `>>`:

```bash
for p in false true; do
  (umask 077; kubectl logs -n mcp-tunnel -l app.kubernetes.io/instance=mcp-tunnel --previous=$p \
    --all-containers --prefix --timestamps --tail=-1 --ignore-errors --request-timeout=20s >> ~/tunnel-logs.txt)
done
```

**Docker Compose** needs a single command, run in the install's deployment directory:

```bash
(umask 077; docker compose logs --timestamps > ~/tunnel-logs.txt)
```

Compose has a complication of its own: one deployment directory can be behind several projects. Run `docker compose ls -a` to find them. For each other project from that directory, repeat the command with `-p <name>` ahead of `logs` and a new file name:

```bash
(umask 077; docker compose -p <name> logs --timestamps > ~/tunnel-logs-2.txt)
```

The same list matters at shutdown. Once the Owner has archived the tunnel, and not before, `docker compose down -t 0` stops the stack and cuts open calls. Each other project is then stopped with `docker compose -p <name> down -t 0`.

On either platform the saved files can hold sensitive data and belong on a safe system. Copying them must not hold up stopping the stack. If the copy hasn't happened by the time the tunnel is archived, stop the stack first and copy the files right afterward.